Luis, a customer service rep at a contract machine shop, opens an angry email about a shipment and doesn't know which command or menu starts the paperwork.

With Anthropic's Claude for Manufacturing plugin installed, he doesn't need to memorize one. He describes the situation, and the right skill picks it up. The `ncr-writeup` skill, which writes nonconformance reports (NCRs), is triggered by requests such as:

- "write up this nonconformance"
- "we found bad parts"
- "raise an NCR"
- "the inspector rejected this lot"
- "a customer is complaining about a part"
- a request to close a specific NCR by its reference, such as "close NCR-2026-0141"

Luis types "a customer is complaining about a part" and pastes the email. A customer complaint email is one of the forms of finding that the skill accepts.